**Skipped `zoom` in my driver. Must I stub it so the run doesn't break?**

No stub is needed. With the beta browser toolset in the Python and TypeScript SDKs, any member (browser action) that your `BetaAbstractBrowserToolset20260801` subclass leaves unimplemented goes to the API marked as disabled. Should Claude call it regardless, the SDK answers with an error and the run carries on.

There's one exception. Overriding `execute`, for example to add logging hooks, makes the SDK count every member as implemented, so Claude is offered every member that's on by default. In that case, turn off the ones you can't serve with `configs`, here on a driver subclass named `MyBrowser` that wraps your own `backend`:

```python
browser = MyBrowser(backend, configs={"zoom": {"enabled": False}})
```